Ravi, a site reliability engineer at a travel company, is about to set up a link between Claude and internal MCP (Model Context Protocol) servers on Kubernetes. He has opened an empty YAML file and is guessing at field names.

The Helm deployment of MCP Tunnels (private beta) starts by downloading the chart's default values file, so guessing is unnecessary. The file includes comments that explain each field. This command fetches it for chart version 0.1.0 and saves it as `values.yaml`:

```shell
helm show values \
oci://us-docker.pkg.dev/anthropic-public-registry/charts/mcp-tunnel \
--version 0.1.0 > values.yaml
```

Ravi then edits that file to add his routes before rendering and installing the chart.